Three months of production history belongs in a nightly CSV, since moving it through Zapier would be slow, expensive and pointless. A single event, like a new work order or a quality hold being raised, is what a Zapier bridge suits. That split between volume and events explains why bulk or historical data bypasses the Zapier/iPaaS rung (Tier 5) and the RPA screen-automation rung (Tier 6) and lands on the scheduled export (Tier 7). It is the one intentional crossover in the seven-tier access ladder of the Claude for Manufacturing custom-connector skill.